**How do I decide which tag a diff gets in a Claude API latency search, especially for a change I wrote up but never ran?**

Read it off the options table. In a measured latency search, where many changes to a Claude API workload are weighed on an eval, every lever looked at has one of four statuses, and the tag on its diff is derived from that status:

- **kept, dropped or can't tell, after meeting the eval:** "measured"
- **kept, dropped or can't tell, before meeting the eval:** "quality not checked"
- **not tried:** "proposed"

A change you wrote up but never ran has the status "not tried", so its diff is tagged "proposed". Its table row still has to give the reason, such as "out of budget" or "needs an eval".